**Q: Just checking my reading: the LSEG swap curve command looks up which swap templates exist before it prices anything, correct?**

Correct. In the LSEG Financial Analytics Plugin, step two of the `/analyze-swap-curve` command is template discovery, and it comes before pricing. The command tells Claude to call the swap pricing tool `ir_swap` in list mode, passing the currency and, if the user supplied one, the reference rate index. From the response, Claude is to extract three things: the available template references, the index details and the conventions. Pricing follows in step three, where the same `ir_swap` tool is called again in price mode.